The manager of an employee-onboarding assistant on Claude Fable 5.2 froze every repair to its chat-history code until the weekly evaluation finishes. The repairs target preserved thinking, which invalidates a `thinking` block once the `system` prompt, `tools` or messages before it are edited.

A blanket freeze is broader than needed. Most preserved-thinking fixes preserve behavior by construction, because they change how history is carried and leave what the model is told alone. Three kinds can change behavior and need the eval:

1. Replacing a compaction scheme.
2. Choosing to drop thinking at a boundary.
3. Changing what Claude is told or trusts, such as moving a file out of `system` or sending fewer reminders.

Moving the handbook file out of `system` thus goes through the eval, while other fixes don't depend on it. A safety fix never waits for the eval.